A fitness app calls Claude through Claude Platform on AWS. Its developer is preparing an IAM role for a scheduled job that collects the cases Anthropic sends for review. To save time, she plans to copy the same permissions onto every engineering role.

The Safety Cases API (beta, part of the Compliance API) supports this job. On Claude Platform on AWS, once the Compliance API is turned on, the calling IAM principal needs two sets of permissions: the IAM actions for Safety Cases, and the two AWS STS actions that every caller needs.

Copying them everywhere is the wrong move. The Safety Case actions cover every workspace, so she should limit who gets them, for example by granting them to the job's role alone. To test that role, she lists Safety Cases. A 200 response means that it can list them, even if the list is empty.